External knowledge restriction is an advanced technique for reducing hallucinations, the factually incorrect or context-inconsistent text that Claude can sometimes generate. The prompt explicitly instructs Claude to use only information from the provided documents and not its general knowledge. A request to draft a press release "using only information from these product briefs and market reports" sets this kind of limit.